**Q: If a caption gets polished after sign-off, the social-content-engine skill just schedules the newest version, right? That's how most tools I've used behave.**

Not in this skill. The social-content-engine skill in Anthropic's Small Business plugin requires that the caption staged for a post be the approved one. A later edit that skipped Checkpoint 3, a checkpoint in the skill's workflow, does not qualify, however recent it is. This is one of three conditions Claude is told to confirm before staging anything, that is, before setting a post up as scheduled. The other two are that every scheduled time is in the future and that every asset URL is a permanent export URL.